**TypeScript complains about `mcpTools(tools)`**

*I listed the tools from my MCP server and called `mcpTools(tools)`. What's missing, and where does the result go?*

You left out the client. In the Anthropic TypeScript SDK, `mcpTools()` from `@anthropic-ai/sdk/helpers/beta/mcp` takes two arguments: the tool list returned by `mcpClient.listTools()`, and the connected Model Context Protocol (MCP) client itself. Put its output in the `tools` field of the beta tool runner, `anthropic.beta.messages.toolRunner()`, which passes the model's inputs to the right tool and sends the result back to the model.

```typescript
const { tools } = await mcpClient.listTools();
const finalMessage = await anthropic.beta.messages.toolRunner({
  model: "claude-opus-5-6",
  max_tokens: 1024,
  messages: [{ role: "user", content: "Use the available tools" }],
  tools: mcpTools(tools, mcpClient)
});
console.log(finalMessage.content);
```